Every time someone at his watershed nonprofit wants to draft a newsletter with Claude, Oliver gets an email asking for permission. He wants routine work to proceed without him while keeping basic guardrails. The example AI use policy in Claude Academy's nonprofit tutorial, written for Claude Team and Enterprise accounts, handles this with an "encouraged" category: everyday work in the organization's Claude account, under two standing rules. First, a person reviews anything before it goes outside the organization. Second, staff leave out names and identifiers when the task doesn't need them. With those rules in Oliver's policy, the communications coordinator can draft the newsletter in the organization's account, omit volunteer names the draft doesn't require, and have a person review it before it is sent.